Priya teaches secondary-school chemistry and plans her free evenings carefully. She built a lab-handout helper by answering Claude's questions in claude.ai, and before she promises colleagues elsewhere a public listing, she wants to know how much work stands between her account and Anthropic's directory.

Her helper is a plugin, a bundle of skills, commands, and connectors, made with **Create with Claude**. Submitting it takes three steps:

1. Ask Claude for the plugin as a folder, in the conversation where it was made, and download the zip.
2. Unzip it and check the manifest, `plugin.json`, and the README. Claude may add fields that the manifest doesn't use, and it leaves placeholders such as her name.
3. Push the folder to a public GitHub repository and submit it.

The steps exist because the directory reads plugins from GitHub and not from a person's account.